**Q: Our mail team rotated the account password yesterday, and today the self-hosted Managed Agents log shows `the server answered 535`. I was about to open a firewall ticket. Is this a network thing?**

Hold the ticket. On a self-hosted Claude Managed Agents server, `the server answered 535` is fixed by correcting `mail.username` or the mail password. After a rotation, the password is the place to start. It is set through the `CMA_MAIL__PASSWORD` environment variable, so update that with the new value, confirm that `mail.username` is still right, and restart the server.

Reachability problems produce other text: `i/o timeout`, `connection refused`, or `lookup`. The `check-mail` command shows these mail messages as well as the log.